**How to Take an Idea from Claude Design to Claude Code**

Anthropic product designer Nate Parrott, who built Claude Design, argues that as models get better at building production software, the most important work moves earlier in the process. That work consists of having good ideas, getting everyone aligned and collecting feedback while an idea is still early. The steps below follow the practices he described on July 24, 2026, when Claude Design was in beta.

1. **Begin in Claude Design.** Parrott assigns it early ideation, collaboration and getting buy-in on a direction before anyone commits to building. If Claude Code is already open, on desktop or in the terminal, ask for a design from that session. To create, edit and sync design projects there, use this command:

```
/design
```

2. **Explore widely.** Parrott uses Claude Design every day for what he calls bread-and-butter design work, such as wireframing early ideas or generating 15 versions of a flow for colleagues to react to.

3. **Make it interactive.** Give Claude your assets and tell it to make them work. In traditional design tools, Parrott notes, a click-through prototype means mocking up each state of each screen and connecting them by hand. Interactive prototypes were what Anthropic's product designers used his internal prototype for as soon as he shared it.

4. **Collect feedback.** Every artifact has a link, which you share as you would share a doc.

5. **Hand off for production.** When the design is ready to become software, pass it to Claude Code, the tool Parrott says to stick with for shipping production software. Claude Code picks up from the existing design work and does not have to start over from a screenshot.